Renaming a rejected MCP server mid-conversation on Claude Opus 5.6 takes one step more than it does for a fresh conversation, and that step counts as an edit to earlier turns. Failing blocks might have to be dropped as a result. The usual MCP connector edits to `mcp_servers` and `tools` still apply. The extra step puts the new name into each `mcp_tool_use` block returned to the API, in its `server_name` field, which C# and Go call `ServerName` and Java and PHP call `serverName`.